A Claude for M365 user normally finds the auto-open switch **In files where you've opened Claude** already on, but two situations make it start off. One is that the add-in cannot confirm the administrator's settings for the current connection, as when the deployment named one connection and the user kept a different one. The other is that an administrator disabled the default. Neither situation locks the switch, and a later change to the default does not override what a user already chose. Administrators disable the default through the feature control named `auto_open.default_on`.